Marisol runs platform operations at a logistics company. A deploy log mentions an identifier, `apikey_01BcDeFgHjKmNpQrStUvWxYz`, and she wants to know which of her organization's Claude keys it refers to: what it is called, who made it, and whether it is still in use.

Anthropic's Admin API has an endpoint for looking up exactly one key. Retrieve API Key is called with `GET /v1/organizations/api_keys/{api_key_id}` and returns information about a single API key in the organization, found by its ID. Marisol places the identifier in the path and authenticates with an Admin API key, which the endpoint requires:

```bash
curl https://api.anthropic.com/v1/organizations/api_keys/apikey_01BcDeFgHjKmNpQrStUvWxYz \
    -H 'anthropic-version: 2026-10-21' \
    -H "Authorization: Bearer $ANTHROPIC_API_KEY"
```

The response is an `APIKey` object describing that one key. It never includes the key's secret value.